# Design Note: Packaging a Team's Claude Code Setup as a Plugin

**Context.** Our skills, agents, hooks, and MCP config have run standalone in one project, which Claude Code supports and which was the right arrangement while one project used them. Now several projects need them, colleagues want copies, and we want versioned releases. Each of those three needs is a reason to make a plugin.

**Where the files move.** Everything goes under the plugin's own directory, the plugin root. We are calling the plugin `my-plugin`:

```text
my-plugin/.claude-plugin/plugin.json
my-plugin/skills/
my-plugin/agents/
my-plugin/hooks/hooks.json
my-plugin/.mcp.json
```

**How names change.** Claude Code prefixes plugin skills and agents with the plugin name, so our `hello` skill will be invoked as `/my-plugin:hello`. If a colleague also installs another plugin with a `hello` skill, the two coexist without a collision. We need to tell the team about the new commands.

**Manifest decisions.** The manifest, `plugin.json`, names and describes the plugin.

- `name` is mandatory and may not include spaces. It identifies the plugin and supplies the prefix described above, so we agreed on `my-plugin` before writing anything else.
- `description` is shown to users in `/plugin`, so it will be written for them.
- `version` could be left out. We will set it, knowing that users remain on that version until we change the field.
- `author` records who to credit. We will fill in its required `name` and skip the optional `email` and `url`.